**How should the federation rule look for a release workflow that deploys through a GitHub environment named production?**

Match the environment in the subject. Environment-gated GitHub Actions deployments carry a `sub` claim of the form `repo:<owner>/<repo>:environment:<name>`, and a Workload Identity Federation (WIF) rule compares that claim before the job's identity token is exchanged for a Claude API access token. In the rule's `match` block, use:

```json
{
  "subject_prefix": "repo:your-org/your-repo:environment:production"
}
```

The other half of the setup happens in GitHub: gate the `production` environment with required reviewers. For deploy jobs, do both. The rule on Anthropic's side limits authentication to runs in that environment, and the reviewers are configured on the environment itself.